Priya maintains a C# service that summarizes long contracts with Claude through Amazon Bedrock. Before each call she guesses how big the prompt is by dividing its character count by four, and the guess is often far off for documents full of tables.

What she wants is token counting, which measures a request in tokens, the units of text that a model processes. The Anthropic C# SDK's Anthropic.Bedrock package added support for token counting on the Bedrock client in version 1.2.0, released on 2026-12-16. Her project still references 1.1.2, which came out a week earlier, on 2026-12-09, and predates the feature. Once she upgrades Anthropic.Bedrock to 1.2.0, she can count tokens through the Bedrock client and delete her character-based estimate.